**I thought prompt caching in the Claude Rust SDK meant picking a specific block and tagging it by hand. Is that the only option?**

There's also a request-level option. Call `.cache_control(CacheControl::ephemeral())` directly on your `MessageCreateParams`, and the request is cached up to its last cacheable block, without you choosing that block:

```rust
use anthropic::types::messages::CacheControl;

let params = params.cache_control(CacheControl::ephemeral());
let message = client.messages().create(params).await?;
```

Tagging a block is still available when you want to place the cache breakpoint yourself, for example with `TextBlockParam::new(long_system_prompt).cache_control(CacheControl::ephemeral())` on a system prompt. You can see the tokens read from the cache in `message.usage.cache_read_input_tokens`. The Rust SDK for the Claude API is in beta.